Approval from Anthropic is needed before a Cloud KMS key or a Cloud Storage bucket can be set for Enterprise Frontier Safeguards (EFS) on a project in Google Cloud's Agent Platform. EFS is Zero Data Retention for eligible organizations, and the keys and buckets in question are the ones it uses for the project. The interface that sets them is the data controls API, which appeared in beta on November 24, 2026.